Uploads of a brewery's batch-log plugin used to reach staff automatically. This week new builds are stored, staff keep the old one, and the upload script has not changed.

The likely cause is a pin, shown in the Claude Enterprise Plugins API as `served_version_pinned: true`. A pinned plugin does not serve new API uploads until someone chooses them. An organization-owned plugin can become pinned with no API call at all, in two ways: an administrator chooses a version in claude.ai, or a member or administrator publishes a version into the plugin and the publish goes through.

The developer can confirm it with `GET /v1/organizations/plugins/{plugin_id}`. The pin is permanent, so the old behavior cannot be restored. The script needs one more step after each upload: `POST /v1/organizations/plugins/{plugin_id}` with `served_version_id` set to the version that staff should get, which pins the plugin again to that version.